Authentication for archiving a vault credential on Google Cloud (Anthropic managed) relies on an access token printed by the `gcloud` command rather than on `$ANTHROPIC_API_KEY`. The curl example for this beta Claude API call, Archive a Credential, sends four headers in total: an empty-body marker, the version, the beta value and the token.

```bash
-H 'Content-Length: 0' \
-H 'anthropic-version: 2026-10-21' \
-H 'anthropic-beta: managed-agents-2026-04-01' \
-H "Authorization: Bearer $(gcloud auth application-default print-access-token)"
```

The shell runs `gcloud auth application-default print-access-token` and places the result after `Bearer`.